**Once I mark a tool as a global entry point, does my MCP App appear on every Claude user's Artifacts page automatically?**

No. Claude checks each user's own setup before listing the app on that person's **Artifacts** page. The user must have connected your connector, must not have turned it off, and must not have set the marked tool to **Blocked**. If any of these fails, the app is absent and Claude displays no error.

These checks apply to you during testing as well. Users also need the unified Claude experience, which combines chat and Cowork, and their organization must have access to entry points.